Depending on how attempts are counted, Claude Opus 5.5 with Claude Haiku 5.5 subagents and a delegation prompt trailed Claude Opus 5.5 alone at `medium` effort by 4.2 or by 1.7 percentage points on Anthropic's 134-task coding benchmark. The smaller gap, with an interval from 4.4 fewer to 1.1 more, drops every attempt on either side that a safety check stopped or the evaluation voided. Such voided attempts, 72 of 2,010 for this setup and 57 of them in one run, hit only subagent configurations and scored as failures. The evaluation's rules therefore caused some of the loss, but not all of it.